**Gaps in the analytics chart**

A personal budgeting chatbot logs the length of the model's reasoning for every turn. On the dashboard, one conversation reads 400, nothing, nothing, 650, and the developer opens a ticket titled "logger drops rows".

The logger may be working correctly. The chatbot uses adaptive thinking on the Claude API. Thinking is the work Claude does before answering, and under the `adaptive` type Claude determines for each request whether to do it. A single conversation can mix turns that include thinking with turns that have none.

The dashboard should record "no thinking" as a normal outcome, and any code that reads a thinking block should first check that one exists. Frequency also depends on effort, which influences how often Claude thinks. Claude Fable 5.2, for example, thinks before almost every reply at `high` effort and higher.